**I administer Claude Code for our engineering org. What control do I have over the plugins people use?**

Managed settings give an organization three kinds of plugin control in Claude Code:

* **Allowlist or block marketplaces**, the catalogs that plugins are installed from.
* **Force-install plugins**.
* **Turn off session-only loading** of plugins.

This reach includes Anthropic's official marketplace. Claude Code normally adds it the first time someone starts an interactive terminal session, but a managed policy can block that. These controls are worth knowing because a plugin from any marketplace, whether official, community, or third-party, can run code with the privileges of the user who installs it.